**`page` and `next_page` in List Service Accounts**

`page` is an optional string query parameter of List Service Accounts (`GET /v1/organizations/service_accounts`, beta organization API of the Claude API). It takes the cursor that a previous response returned in its `next_page` field. The cursor is opaque, meaning it is passed back as received. A `next_page` value of null signals that no more results remain.

```
GET /v1/organizations/service_accounts?page=<next_page value from the previous response>
```